Enrollment in Claude centralized management, in beta on Enterprise plans, is a short approval flow. The person who starts setup proposes parent organization admins, and starting counts as approval for the child organizations they administer. Eligible admins of the remaining child organizations review the proposal, can nominate admins from their own organizations, and approve. The last approval enrolls the parent, which can't be undone. Everyone proposed who is still eligible at completion becomes a parent organization owner, and owners can add admins afterward on the Admin roles page.